**Q: I keep seeing something called Gamma among the plugins on claude.com. What is it for?**

Gamma is a plugin listed in the Claude marketplace on claude.com, and its purpose is making content with AI. The listing's one-line summary reads "Create presentations, docs, socials, and sites with AI." Spelled out, that means four kinds of output: presentations, documents, social media posts and websites. The listing describes turning your ideas into any of these directly from Claude, so the request starts in Claude itself. The marketplace page for Gamma, at claude.com/marketplace/plugins/gamma, has an "Add to Claude" link.